**Q: How do I make "auto" the default permission policy for the built-in tools of a Claude Managed Agents agent? I'm using Go and the union types are hard to navigate.**

Set it in `DefaultConfig`, the default configuration of the built-in agent toolset. That field lives inside `BetaManagedAgentsAgentToolset20260401Params`, and its `PermissionPolicy` is a union in which the `OfAuto` variant selects auto. This entry goes in the `Tools` list passed to the beta call `client.Beta.Agents.New`:

```go
{
    OfAgentToolset20260401: &anthropic.BetaManagedAgentsAgentToolset20260401Params{
        DefaultConfig: anthropic.BetaManagedAgentsAgentToolsetDefaultConfigParams{
            PermissionPolicy: anthropic.BetaManagedAgentsAgentToolsetDefaultConfigParamsPermissionPolicyUnion{
                OfAuto: &anthropic.BetaManagedAgentsAutoPolicyParam{},
            },
        },
    },
},
```

Watch the pointers: `OfAuto` takes a pointer to an empty `BetaManagedAgentsAutoPolicyParam`, whereas `DefaultConfig` and `PermissionPolicy` are plain struct values.